Listing tunnel certificates with the Anthropic Terraform provider takes exactly one mandatory piece of information: which tunnel to look at. A tunnel is identified by a string of the form `tnl_...`. In the `anthropic_beta_tunnel_certificates` data source, that string goes in the argument named `tunnel_id`, and no other argument has to be set.

```hcl
data "anthropic_beta_tunnel_certificates" "certs" {
  tunnel_id = "tnl_..." # the one required argument
}
```